**Is a key outage always reported as a 400?**

*My Plugins API client for Claude Enterprise handles an unavailable customer-managed encryption key by matching `cmek_key_disabled` and `cmek_key_network_blocked` on 400 responses. I believe that covers every error we could see in that situation. Anything missing?*

One status is missing: `503`. While the key is unavailable, the affected requests can return `503` as well as the `400` codes you already match. That includes archive downloads, plugin creates, version creates, served-version changes, and deletes. It also includes reads and lists, which normally succeed with the five encrypted fields set to `null`. Add a `503` branch to the client for all of these calls, so that a key outage isn't assumed to show up only as a `400`.